**Auto mode in Claude Code**

Auto mode is a Claude Code permission mode that lets Claude execute without routine permission prompts. A classifier model reviews actions before they run and blocks the ones it judges risky. The classifier looks for three kinds of action: those that go beyond your request, those that target unrecognized infrastructure, and those that follow hostile content Claude read. Fewer prompts don't amount to a guarantee of safety. Use auto mode for tasks where you trust the general direction, and don't treat it as a replacement for review on sensitive operations.